Before recommending an add-on to the front-desk staff at her guesthouse, Hana likes to write down exactly what it contains. Her staff often field guests' questions about nearby places to eat and local services, and she is considering a Claude plugin for that. She wants the precise name of each tool it comes with.

For the Yelp plugin, her note will be short. Its listing in the Claude marketplace, at claude.com/marketplace/plugins/yelp, has a "Tools" heading with a single entry:

```
yelp_search_local_businesses
```

No other tool appears under that heading. The listing describes the plugin as a way to search for any local business need and view results powered by Yelp, covering service professionals, restaurants and other nearby businesses.